**I'm building my first MCP client. A person will sign in and approve access to a server. Which extension do I have to add for that?**

None. Standard interactive user authorization is covered by the core Model Context Protocol (MCP) specification, so no authorization extension is needed. The core specification's OAuth 2.0 framework handles exactly what you describe: a user interactively grants an MCP client permission to access a server on their behalf.

The two official extensions serve other situations. OAuth Client Credentials is for machine-to-machine access without a user, and Enterprise-Managed Authorization is for employees who access MCP servers through their organization's identity provider. For your sign-in-and-approve flow, implement the core MCP authorization framework.